A mobile developer named Tomás started a refactor in his browser on the train and now wants to pick it up in his terminal. The command fails with `Remote Control session expired`, which puzzles him, because he never tried to steer a local session from another device.

The wording comes from shared plumbing. Claude Code's `--teleport` flag, which moves work between the cloud and the terminal, connects through the same Remote Control session infrastructure that Claude Code cloud sessions use. Authentication and session-expiry problems therefore appear with Remote Control wording, such as `Remote Control session expired` or `Access denied`. The connection token behind the link is short-lived and scoped to one account. Tomás runs `/login` locally to refresh his credentials, checks that he is signed in to the account that owns the session, and reconnects.